`claude mcp reset-project-choices` brings back Claude Code's prompt to approve the Model Context Protocol (MCP) servers defined in a project's `.mcp.json` file. Use it when you dismissed that prompt. Run the command, then restart Claude Code to see the prompt again:

```bash
claude mcp reset-project-choices
```

Once you approve the servers, `/mcp` lets you check that they show as connected.